**Reusing a review process you have already corrected**

After a lawyer has worked with Claude to bring an NDA review up to the team's standards, that effort can carry forward. The process, meaning the check against the playbook as adjusted by the lawyer's follow-up corrections, can be saved so that Claude repeats those steps when another NDA arrives. The Claude feature for this is the skill, which teaches Claude to do one task your team's way.